**Our periodic Agent Skill evals are turning up different kinds of trouble. How do experienced teams decide between fixing, merging, and killing a Skill?**

Match the action to the signal in the evaluation results:

| Signal | Action |
| --- | --- |
| Trigger accuracy is falling | Revise the Skill's description or instructions |
| Coexistence conflicts with other Skills | Consolidate the overlapping Skills or narrow their descriptions |
| Output quality is consistently low | Rewrite the instructions or add validation steps |
| Failures persist across updates | Deprecate the Skill |

Trigger accuracy means activating for the right queries only, and coexistence means not degrading other Skills. Deprecation is the response when an Agent Skill has been updated and still keeps failing.